To get the body of a `.with_raw_response` result in the `anthropic` Python SDK 1.x, call a method instead of reading an attribute. Sync code is not exempt from this edit. What 0.x exposed as the `text` attribute now comes from `text()`, and what it exposed as `content` now comes from a method with a different name, `read()`.

```python
# sync client
r.text()        # was r.text
r.read()        # was r.content

# async client
await r.text()
await r.read()
```